**If I go from 10 transcripts to 40 in a Managed Agents dream, should I budget about four times as much?**

Approximately, provided the transcripts are of similar length. For dreams, the research-preview Claude Managed Agents jobs that rebuild a memory store from past sessions, cost grows roughly linearly with two things: how many input sessions you supply and how long they are. Forty short sessions and forty long ones will therefore not cost the same. Treat the multiplier as an estimate, and read the exact token totals from the dream's `usage` field. A dream accepts 1 to 100 sessions, but the recommended path is to begin with a small batch, inspect the output memory store, and add more sessions only when the curation quality satisfies you.